In a US study, participants sign a HIPAA Authorization that permits their Protected Health Information (PHI) to be used for research and disclosed to the sponsor, to regulators and for safety reporting. That document states which types of PHI are involved, who may use or disclose them, for what purpose, when the authorization expires or that it does not expire, and that it can be revoked. Anthropic's clinical-trial-protocol skill (anthropics/life-sciences repository) places these requirements in Section 10.3, Confidentiality and Privacy.